A community theatre's ticketing agent runs on Claude Managed Agents and has a tool that returns money to patrons. After pasting Anthropic's "Payments, account numbers, and financial records" block into the system prompt, the developer considers removing the box office manager's sign-off step, reasoning that the prompt now forbids unsafe transfers.

The sign-off should stay. The block is guidance that steers Claude, and it enforces nothing. Every call to any tool that can move money needs a person's approval, and that holds on Claude Managed Agents too, where Anthropic covers the setup under "Approve risky actions."

A second step belongs on the launch list. The block can change how Claude handles ordinary work, so the developer runs it against the theatre's real tasks, such as seat changes, patron replies and nightly sales reports, and reviews the results.